`.anthropic-memory-store` should stay exactly as it is in each memory store directory of a self-hosted Claude Managed Agents sandbox (beta). This marker file ties the directory to its store. Removing or altering it has two consequences as long as the directory still holds files. First, the worker does not sync that directory. Second, the worker does not remove it upon finishing with the session, so the directory is left on the filesystem.